**How the `Waiting for API response` banner clears in Claude Code**

The `Waiting for API response` banner, which Claude Code displays when a request has gone without data for a while, needs no action to dismiss. It disappears by itself as soon as data resumes or a retry succeeds. A banner that comes back on every attempt is a different matter and should be treated as a network issue.